**Q: Once I link my athenahealth record to Claude, can I change my mind later and cut off access?**

You can. According to the athenahealth (beta) listing on the Claude marketplace, you are the one who decides what information Claude can access when your medical record is linked through the athenaPatient MCP connector. That choice isn't locked in: the listing says you can update or revoke the permission at any time. Updating changes which information Claude is allowed to access, and revoking withdraws the permission you gave.